**Q: Code review question. A teammate catches `thread_not_found` only if five minutes have passed since the last request. Is that check safe when we send async tool results?**

It isn't. Expiry after 5 minutes is just one reason a Messages API message thread (beta) can't be continued. A continue request that sends an async tool result can return a 404 with `error.details.error_code: "thread_not_found"` even on a thread you used a moment ago, and the error doesn't say why. Handle it every time you send a late result, whatever the clock says. In the Python SDK:

```python
try:
    reply = client.beta.messages.create(
        model="claude-opus-5-6", max_tokens=16000,
        messages=new_messages,
        thread={"type": "continue", "previous_message_id": previous_id},
        betas=["message-threads-2026-08-12"],
    )
except anthropic.APIStatusError as e:
    body = e.body if isinstance(e.body, dict) else {}
    code = ((body.get("error") or {}).get("details") or {}).get("error_code")
    if code != "thread_not_found":
        raise
    reply = None  # replay the full conversation in a new create request
```